**The API call for a legal summary in Python**

*I have my summarization prompt in a string. What does the Python SDK call look like, and how do I get the summary out of the response?*

Call `client.messages.create` with the model, an output limit, a system prompt that sets the role, and your prompt as the user message. This version uses Claude Opus 5.6:

```python
import anthropic

client = anthropic.Anthropic()

response = client.messages.create(
    model="claude-opus-5-6",
    max_tokens=16000,
    system="You are a legal analyst specializing in real estate law, known for highly accurate and detailed summaries of sublease agreements.",
    messages=[{"role": "user", "content": prompt}],
)

summary = next(block.text for block in response.content if block.type == "text")
```

The `prompt` variable holds your instructions and the agreement text. Because `response.content` is a sequence of blocks, the last line selects by type: it finds the first block whose `type` is `"text"` and returns that block's `text`.